**Q: To save a review cycle I'd like to bundle the production `prefix_mismatch_behavior` value with my system prompt fix. Any reason not to?**

Keep them apart. In a preserved-thinking migration on the Claude API (Claude Opus 5.5 and later, Claude Fable 5.2 and other supported models), the production setting is its own change and the last one. It chooses between `"error"`, which fails requests whose earlier history was edited, and `"drop_block"`, which drops the reasoning after the edit.

First fix each cause and replay your slice, the set of captured conversations used for measurement. Apply the setting only after that replay shows zero new dropped thinking blocks for every cause you fixed, and only with explicit approval. If a measured cause remains unfixed, do not choose `"error"`.